**Asking an owner to add a connector in Claude**

*Q: At my last company (Claude Team) I could request a connector from the directory. Now I'm an admin on Enterprise, and I can see the setting but can't flip it. Bug?*

It's working as designed. Users who can't add connectors themselves can select "Request" on a connector's page in the Connectors Directory, which asks an owner to add it. The default depends on the plan. Team plans have connector requests on by default. Enterprise plans have them off, and nothing changes until an Owner turns on "Let members request connectors."

Only Owners and Primary Owners can change that setting. Other admins, like you, can view it but not edit it, so ask an Owner to switch it on.